**Does Legacy ZDR apply to Claude Fable 5.2 and Claude Mythos 5.2?**

*I'd assumed new models are automatically usable under legacy zero data retention. True for these two?*

No. Claude Fable 5.2 and Claude Mythos 5.2 both require data to be retained for 30 days. Neither can be used under legacy zero data retention, abbreviated Legacy ZDR, except where Anthropic has expressly authorized it. The two models are classed as [Covered Models](https://support.claude.com/en/articles/15425695). The rule is identical for both, so choosing Claude Mythos 5.2 over Claude Fable 5.2, or the reverse, makes no difference to the 30-day retention requirement.